**Q: I just installed the law-student plugin from Anthropic's claude-for-legal repo. What will it ask me about my program during setup?**

Setup is the `/law-student:cold-start-interview` skill, and the questions about your program come in Part 1, titled "Where you are," which is budgeted at about one minute. It covers four things. The first is your year: 1L, 2L, 3L or LLM. The second is your school type, given as T1, T2, T3 or T4. The third is this semester's classes, with each class's name, its exam format and how far you are into the syllabus. The last is your bar jurisdiction and target exam date, which you only need to give if you know them.